**Checklist for "I can't see the Security posture page"**

*A member reports that the Security posture page in claude.ai isn't visible to her. What should I rule out, and in what order?*

Start with the organization. No role gives access unless Security posture is available to your organization in the first place.

Next, check where she holds her role. It must be held in your organization itself; a role in the parent organization doesn't count, whichever role it is.

Then look at what her roles grant. The qualifying access is **Owner**, **Primary owner**, a custom role with **Owner access**, or **Can manage** or **Can view** in a custom role's **Security posture** row. Custom roles count only if her role type is **Custom**. A member whose roles give none of this access cannot see the page.